A coding instructor is preparing a workshop where attendees let Claude call a temperature function. Some use TypeScript, some use Python with uv, and others use Python with pip. She needs a run command for each group on her handout.

With the Claude Agent SDK, attendees put three pieces in one file, `weather.ts` or `weather.py`: the custom tool definition, the in-process MCP server that wraps it, and the `query` call. They then run the file from a terminal.

TypeScript:

```bash
npx tsx weather.ts
```

Python with uv:

```bash
uv run weather.py
```

Python with pip, after activating the virtual environment where the SDK is installed:

```bash
python weather.py
```

No separate server process is started, because the MCP server runs inside the application. When the file defines a `get_temperature` tool and asks about San Francisco, Claude calls the tool and the script prints a one-line answer with the current temperature.